**I assume I should track 720p subscriptions myself in the Zoom Video SDK and drop extra ones to a lower quality. Is that the recommended pattern?**

Yes, that is what the Zoom plugin's HD video resolution guide shows. The Video SDK allows two concurrent 720p streams, so the example counts against that cap:

```javascript
const MAX_720P_STREAMS = 2;
let current720pCount = 0;

async function subscribeToVideo(userId, preferredQuality) {
  let quality = preferredQuality;
  
  if (quality === VideoQuality.Video_720P) {
    if (current720pCount >= MAX_720P_STREAMS) {
      console.warn('Max 720p streams reached, using 360p');
      quality = VideoQuality.Video_360P;
    } else {
      current720pCount++;
    }
  }
  
  await stream.attachVideo(userId, quality);
}
```

The first two 720p requests increment the counter. After that, each further 720p request becomes `VideoQuality.Video_360P` before `stream.attachVideo(userId, quality)` is called.